On Google Cloud (Anthropic managed), the Claude API's beta organization endpoint Delete External Key is reached through `claude.googleapis.com`, under the project's `locations/global/claudeOrganization/invoke` path. Its bearer token is the output of `gcloud auth application-default print-access-token`. A config that any workspace still references cannot be deleted.

```bash
curl https://claude.googleapis.com/v1/projects/$ANTHROPIC_GOOGLE_CLOUD_PROJECT/locations/global/claudeOrganization/invoke/v1/organizations/external_keys/$EXTERNAL_KEY_ID \
    -X DELETE \
    -H 'anthropic-version: 2026-10-21' \
    -H "Authorization: Bearer $(gcloud auth application-default print-access-token)"
```